**My OpenShell gateway config passed preflight, so why does the container keep restarting?**

A clean preflight did not guarantee a clean start on NVIDIA OpenShell 0.1.2, according to the ISSUES.md file of the openshell-policy reference implementation in Anthropic's claude-quickstarts repository. The project ran `openshell-gateway --config … config preflight` against a v2 gateway config with `compute_driver = "docker"`, TLS on (`OPENSHELL_TLS_CERT`/`_KEY`/`_CLIENT_CA`) and `gateway_jwt`, but with no `guest_tls_*` keys. Preflight exited 0. The gateway then failed at startup, and its container restarted in a loop. The startup error read:

```
gateway TLS requires guest_tls_ca, guest_tls_cert, and guest_tls_key in [openshell.gateway] when using the docker compute driver
```

If your config has that shape, check whether those three keys are missing.